**When a page throws many native dialogs**

If a custom driver dismisses seven native dialogs before its next state report, Claude sees individual text lines for three of them and a count covering the other four. The beta SDK browser toolset, available in Python and TypeScript, writes this text apart from the `browser_state` block. A local path inside a dialog's message stays visible, since the SDK does nothing to hide it. The driver reports each dismissal as a `BetaDialogDismissed` entry, or `{ type: "dialog_dismissed", kind, message }` in TypeScript.